# Port and environment variables for an SDK-free Zoom RTMS server

Port 3000 is the default, and setting `PORT` overrides it. Three more environment variables supply the credentials: `ZOOM_CLIENT_ID` for the client ID, `ZOOM_CLIENT_SECRET` for the client secret and `ZOOM_SECRET_TOKEN` for the secret token. These settings belong to the JavaScript server in `manual-websocket.md`, the Zoom plugin's SDK-free RTMS example in anthropics/knowledge-work-plugins, which requires the `express`, `ws` and `crypto` modules.

```javascript
const PORT = process.env.PORT || 3000;
app.listen(PORT, () => {
  console.log(`RTMS server running on port ${PORT}`);
});
```